Managed-config URL settings in third-party (3P) deployments of Claude Desktop underwent a breaking change in v1.32352.0 (2026-08-17). They began rejecting any value with embedded credentials, meaning a URL of this form:

```
https://user:password@host…
```

A configuration that relied on such a URL failed to load until the credentials were removed. The stated way to send authentication instead was `bootstrapHeaders` / `bootstrapHeadersHelper`, two settings available from version 1.32885.1.